**Q: I already own a domain. I believe Instant Website by WeInc can use it, but that it's a paid feature. Correct?**

Correct on both counts. With Instant Website by WeInc, a plugin in the Claude marketplace, Claude can connect a domain you already own, using the `connect_domain` tool. If you don't have one yet and want your own web address, Claude can check whether a name is free with the `check_domain` tool. Having your own domain is part of a paid WeInc plan. The free option is the site's own weinc.app address, where making the site and putting it live cost nothing.